Step 2M-b, diligence structure, belongs to the cold-start-interview skill of the corporate-legal plugin in Anthropic's claude-for-legal repository. It tells Claude to begin by asking an M&A user for a standard diligence request list or a prior issues memo. When one is shared, Claude extracts the category structure, materiality thresholds and house format and skips the matching questions. Otherwise it asks how the request list is organized (by function or by document type), what the materiality threshold is, which VDR (virtual data room) is usual, such as Intralinks, Datasite, Box or SharePoint, and which AI-assisted review tools, such as Luminance or Kira, are in use.